**My Claude API cost script uses one fixed rate table per model. Are there requests where that gives the wrong answer?**

Two cases call for different rates. The first is Claude Haiku 5.5, where you apply the long context pricing rates that match each request's prompt length. Count cache reads and cache writes when you determine that length, not just uncached input.

The second is fast mode, the higher-speed option enabled with `speed: "fast"` on Claude Fable 5.2 or Claude Opus 5.5. When a response's `usage.speed` is `"fast"`, price it with the fast mode rates. Have your script choose rates per request, checking prompt length for Claude Haiku 5.5 and `usage.speed` for fast mode.